After a Model Context Protocol (MCP) client connects to an MCP server, the two exchange specific message types that the MCP specification defines. Two jobs come up most: learning what tools the server has available, and executing a tool to get its results. Discovery is handled by ListToolsRequest with its reply ListToolsResult, while execution is handled by CallToolRequest with its reply CallToolResult.